The close-management skill in Anthropic's finance plugin recommends a daily close status meeting during the month-end close period. The meeting is a brief standup of 15 minutes with four steps. First, the team reviews the status board, walking through open tasks and flagging any that are behind. Second, it identifies blockers, meaning issues that prevent tasks from being completed. Third, it reassigns ownership or escalates blockers so they are resolved quickly. Fourth, it updates the timeline: if any tasks are at risk, it assesses their impact on the overall close.